Correcting a rewrite approach on three products costs nothing, but undoing a bad pattern after it has reached hundreds of listings takes a long time. Two safeguards follow from that. Claude is told to present three complete before-and-after pairs and settle the pattern with the owner ahead of any batch, and then to apply changes 20 to 25 products at a time, each group separately approved. These approval steps are part of the catalog refresh in the `seo-ai-visibility` skill of Anthropic's Small Business plugin.